Where the TRES ledger and on-chain balances disagree, the mismatch is a reconciliation gap. The TRES Finance plugin for Claude Code handles these through an interactive HTML dashboard equipped with plug-once and auto-fill actions. Querying the gaps, rendering that dashboard and resolving the gaps are all the work of one skill, named `tres-recon-gaps`.